# Troubleshooting: an approved MCP extension does not work in my SDK

**Symptom.** An extension to the Model Context Protocol (MCP), meaning an optional capability beyond the core protocol, has been approved, but your client or server built on an MCP SDK shows no sign of it. The causes below come from SEP-2133, the extensions proposal created on 2025-01-21. It is Final and kept as a historical record, so confirm details against the current specification.

**Cause 1: the SDK has not implemented it.** Approval permits adoption without compelling it: approved extensions MAY be implemented in additional clients, servers and SDKs. Look in your SDK's documentation, which SHOULD list supported extensions.

**Cause 2: you have not opted in.** Where an SDK does implement an extension, it MUST ship disabled by default. Enable it explicitly.

**Cause 3: you followed instructions for a different SDK.** SEP-2133 sets no structure or packaging for extensions. One SDK may offer extension points, another a plugin system, and another something else, so use the method that your own SDK provides.

**Cause 4: you searched the core specification for the rules.** The core spec MAY link to relevant extensions, as the authorization page may link to ext-auth extensions, but these SHOULD be links only and not copies of specification text, and they MUST be clearly advertised as optional. SEP-2133 planned a page at modelcontextprotocol.io/extensions linking to each extension's specification.

**Cause 5: the follow-up work is pending.** Once the SEP is approved, its author SHOULD produce a PR that adds the extension to the extension repository and references it in the main spec. Check whether that PR has landed.